An oral-history archive feeds interview transcripts to Claude to build subject indexes. A 650,000-word collection was sized to fit in 1M tokens using a rule of thumb from an older model, yet on Claude Opus 4.7 it overflows.

The cause is the tokenizer, which converts text into tokens. The current tokenizer was introduced with Claude Opus 4.7, and on it the model's 1M-token context window holds roughly 555k words, or 2.5M Unicode characters. Models before it fit about 750k words in 1M tokens. Identical text therefore uses more tokens on the current tokenizer.

At 650,000 words, the collection sits under the old estimate and over the new one. The archive's developer should change the size check to about 555k words or 2.5M characters for Claude Opus 4.7 and split this collection into parts. Both figures are approximate, so some margin is sensible.